`httpx` was the HTTP layer of the `anthropic` Python SDK in the 0.x releases. With 1.x, the Claude API's Python SDK moved that layer to `httpx2`, a maintained fork of the same library. During an upgrade, modules containing `import httpx` or `from httpx` deserve a look, because they may hand `httpx` objects to the SDK. HTTP mocking and tracing tools that patch `httpx` need review as well, since they silently stop seeing SDK traffic on 1.x.